Before the research agent in Anthropic's claude-cookbooks repository can be run once with `docker run`, its container image has to be built. The build is started from `claude_agent_sdk/`, one level above the `hosting` folder, so the command names the Dockerfile by its relative path:

```bash
docker build -f hosting/Dockerfile -t research-agent .
```

Here `-f` selects `hosting/Dockerfile`, and `-t` names the resulting image `research-agent`.